**Q: This one has me stumped. I click Connect on my MCP connector in claude.ai, and the browser opens `/authorize` on my MCP server's own domain. That page doesn't exist! My login lives with a separate identity provider. Why is Claude sending people there?**

Claude goes there as a fallback. During OAuth discovery, it tries to read your protected resource metadata, the RFC 9728 document from which it learns where your authorization server is. When Claude can't read that document, it treats your MCP server's origin as the authorization server. The browser then opens a sign-in page at `/authorize` on the MCP host, and the sign-in fails because nothing is there. Confirm from a public network that the metadata returns `200` with valid JSON:

```bash
curl -i https://your-server.example.com/.well-known/oauth-protected-resource
```